An astronomy club's observing-log agent went live without anyone filling in a form, so its maintainer is puzzled when a friend insists that she had to ask Anthropic for permission to use the same hosted agent service.

Both of them can be right. Claude Managed Agents is in beta, and an organization without HIPAA readiness enabled can use it with cloud or self-hosted sandboxes without applying, given credentials and the beta header `managed-agents-2026-04-01`. Two features inside that beta, MCP tunnels and dreaming, sit in a more limited research preview and are enabled by request.

If the maintainer wants either of them, he requests access to the research preview at https://claude.com/form/claude-managed-agents. If the club's agent uses neither MCP tunnels nor dreaming, that request is unnecessary.